**Q: I keep a local copy of the memories in my Amazon Bedrock memory store. My understanding is that I have to download each memory's full text to see whether it changed. Is there a lighter way?**

Downloading the text isn't necessary. In the Claude API's beta memory endpoints on Amazon Bedrock, each memory is returned as a `BetaManagedAgentsMemory` object, a text document at a path inside a memory store. Two of its fields, `content_size_bytes` and `content_sha256`, are always set.

That holds even when the response uses `view=basic`, where `content` itself is `null`. Store the `content_sha256` and `content_size_bytes` values you last saw for each memory and compare them with the values in a later response. A difference tells you that the content changed, and you can then fetch the text of that memory alone.